**Code review: reading a Claude response with the Anthropic PHP SDK**

A pull request adds this call to the Claude API:

```php
$message = $client->messages->create(
    model: 'claude-opus-5-6',
    maxTokens: 16000,
    messages: [
        ['role' => 'user', 'content' => 'What is the capital of France?'],
    ],
);

echo $message->content[0]->text;
```

**On the request.** No changes needed. `model`, `maxTokens` and `messages` are passed as named arguments in the camelCase style that the PHP SDK uses, and the user turn has its `role` and `content` keys.

**On the last line.** This has to change before merging. It assumes that position zero of `$message->content` always holds text. That array is polymorphic, meaning its elements can be of different classes: `TextBlock`, `ToolUseBlock` or `ThinkingBlock`. Reading `->text` from the first element throws whenever that element is something other than a `TextBlock`. One case is a request with extended thinking enabled, where a `ThinkingBlock` comes ahead of the answer.

**Requested fix.** Iterate over the blocks and test the type before touching `->text`. The original line was after a single piece of text, so the loop should stop at the first match:

```php
foreach ($message->content as $block) {
    if ($block->type === 'text') {
        echo $block->text;
        break;
    }
}
```

If the author wants all of the text blocks in the response, removing `break;` makes the loop echo each of them while still skipping thinking and tool use blocks.